Step 6 of the cash-flow-snapshot skill in Anthropic's Small Business plugin is a chat summary. In the skill's worked example, it gives the date range, the data sources, the expected, low and high net for the 30-, 60- and 90-day windows, the flagged risks and the confidence band. It closes with a disclaimer about the forecast: "It is not a substitute for accounting advice — verify with your bookkeeper before making financing decisions."